Every agent sign-in fails the audience check at a property management platform. The developer wrote the check to compare against the MCP server's address, expecting the incoming JWT to name the place where the tools live.

The JWT is a workload authorization grant from Claude Managed Agents, a beta feature available by request, and it identifies an agent and its organization. Its `aud` claim names the authorization server. The value is an array containing only that server's issuer URL, exactly as it appears in the server's metadata:

```json
{
  "aud": ["https://auth.example.com"]
}
```

The fix is to check that `aud` is exactly the server's issuer, either as a string or as the only item in an array. The MCP server is named separately, in the `resource` parameter of the token request.